# Worked example: reading a key press from the Claude computer toolset

In Anthropic's beta Messages API, actions of the computer toolset are typed as `BetaComputerToolUseBlock`, a union of 17 block types with one type per action. This example reads the block for the `key` action, `BetaComputerKeyToolUseBlock`. The `id` value is illustrative.

```json
{
  "type": "tool_use",
  "id": "call_1",
  "name": "key",
  "toolset_name": "computer",
  "input": { "text": "Down", "repeat": 5 }
}
```

The pair `name: "key"` and `toolset_name: "computer"` identifies the action and its family. The `input` is a `BetaComputerKeyInput`. Its `text` names the key or key-combination, here the Down key. Its `repeat` asks for five presses. That field is optional, defaults to 1 and accepts 1 to 100.

Changing `text` to "ctrl+s" would describe a combination, because "+" joins modifiers with a key. "alt+Tab" and "ctrl+shift+Escape" follow the same rule. Letter case does not matter in key names. Supported common names include "Return", "Tab", "Escape", "Up", "Down", "Left", "Right", "Home", "End", "Page_Up", "Page_Down", "Delete" and "BackSpace".

The example omits the optional `caller` field. When present, it is a `BetaToolUseCaller`, which tells whether the model invoked the call directly or a server tool did so on its behalf.

A handler written for this block covers one action out of 17. The other 16 are hold key, type, cursor position, mouse move, left mouse down, left mouse up, left click, left click drag, right click, middle click, double click, triple click, scroll, wait, screenshot and zoom.